**Launch readiness review: the timetable-lookup agent**

*System under review.* A Python agent that uses the beta browser toolset in the Anthropic SDK to read a transit operator's timetable pages. The toolset needs a driver, meaning the developer-supplied component that operates the browser. A driver may come from a provider or be written in-house.

**Finding 1 (blocking): the driver is sample code.** The team copied the example from the `browser-toolset` folder of the anthropics/claude-quickstarts repository. That driver, available in Python and TypeScript, controls Chromium over the Chrome DevTools Protocol (CDP), and it isn't production code.

*Action.* Try providers' drivers first; with one, an agent takes a few lines. If none fits, write a custom driver with a browser automation library such as Playwright, and plan for it as advanced work.

**Finding 2 (blocking): no checks are configured.** The SDK runs the checks that a developer configures and sends the driver each call that passes. The agent should visit only the operator's site, yet nothing expresses that.

*Action.* Configure a URL policy for the `navigate` action. Decide whether an approval callback is also wanted.

**Finding 3 (blocking): the toolset is never closed.** The author assumed that the tool runner, `client.beta.messages.tool_runner(...)`, cleans up when its loop finishes. It never closes the toolset.

*Action.* Create the driver in a `with` block that surrounds the runs. A TypeScript port would call `await browser.close()` in a `finally` block.

**Finding 4 (approved): one driver instance handles the morning's batch of lookups.** This reuse is supported, since a single instance can serve several runs. Keep it, and place the whole batch inside the `with` block from Finding 3.